An evaluation pipeline might load saved Claude Fable 5.2 transcripts and resend them under a separate, unlinked account. Those replays run without the original reasoning, because the API discards it. Routing each transcript back through its producing account, or a linked account, prevents the loss. The parts of the transcript subject to this rule are the Claude Fable 5.2 thinking blocks.